Up to 600 images or PDF pages can go into a single Claude API request when the 1M token context window is in use. A 400-page PDF, for example, is within that page count, whereas it would have exceeded the earlier ceiling of 100. The number comes from the per-request media limit, which was increased on March 13, 2026.